**When an interval is the wrong trigger in Claude Code**

If you want Claude Code to hear about a CI failure when it occurs, asking again on a timer is not the right fit. Have CI deliver the failure into the session directly, which is what Channels are for. A different need is having Claude continue, one turn after another, until some condition is reached. For that, choose `/goal`. Interval-based scheduled tasks such as `/loop` remain the tool for repeating a prompt on a schedule.